The engineer behind a veterinary clinic chain's appointment-notes plugin tries to promote a release and gets `400 scan_failed`: the content scan, claude.ai's check of newly stored versions, completed with `fail`. Her team has read the flagged files and still wants to ship.

The override lives in claude.ai. There, an organization owner, or a member whose custom role can manage **Libraries**, can allow a version whose scan failed. The Plugins API (Claude Enterprise only) can then report that scan with `status` `completed`, `assessment` `warn`, and the failed scan's `reason`. For as long as it reads that way, the `warn` rules apply, so members can be served the version and she can promote it with an Enterprise Admin API key holding `write:plugins`:

```
POST /v1/organizations/plugins/{plugin_id}
{"served_version_id": "<the allowed version's ID>"}
```